A shared workstation is moving to a department that does not use the agency's AI tools. The technician's ticket says only "disconnect the coding assistant," and her first thought is to delete the configuration that IT pushed.

Taking a device out of the Claude for Government setup for Claude Code (early access) has two steps, and deletion comes second. First, the device's users sign out in a terminal:

```bash
claude auth logout
```

Then she removes the managed settings, the administrator-placed configuration containing `forceLoginMethod` and `forceLoginGatewayUrl` that sends users to the agency's Claude for Government sign-in. Depending on how they were deployed, these settings are a system file, a macOS configuration profile, or a machine-level Windows policy. Since several people use this workstation, she asks each of them who signed in to Claude Code to run the logout command before she removes anything.